# How to make a first call to the Get Per-User Token Usage endpoint

The Claude API's Get Per-User Token Usage endpoint reports token usage per user, which shows who in an organization consumes the most tokens. It is one of the legacy Claude Enterprise usage and cost reports. A new integration should call `GET /v1/organizations/analytics/usage` in the Usage and Cost Analytics API instead. The steps below are for work on the legacy report.

1. **Confirm access.** The organization must be on a Claude Enterprise plan, and the API key must have the `read:analytics` scope. Store the key in the `ANTHROPIC_API_KEY` environment variable.

2. **Choose a start time.** The `starting_at` parameter marks the inclusive start of the range. Its value is a timezone-aware RFC 3339 timestamp such as `2026-09-01T00:00:00Z`. It cannot be earlier than `2026-01-01T00:00:00Z`, and on the first page it must fall on a UTC day no more than 456 days before the current UTC day.

3. **Send the request.**

```bash
curl -G https://api.anthropic.com/v1/organizations/analytics/user_usage_report \
    -H 'anthropic-version: 2026-10-21' \
    -H "Authorization: Bearer $ANTHROPIC_API_KEY" \
    -d 'starting_at=2026-09-01T00:00:00Z'
```

Each part of the command has one job. The URL selects the per-user report. The `Authorization` header presents the key as a bearer token. The `anthropic-version` header is optional on this endpoint, and here it carries the value `2026-10-21`. Because the endpoint uses the GET method, curl's `-G` flag is paired with `-d` so that `starting_at` travels as a query parameter. It is the only query parameter in this minimal request.